# How to make managed Claude Desktop devices ask each user

A bootstrap server is an HTTPS endpoint that sends Claude Desktop each user's configuration. On devices where machine-scoped device management sets `bootstrapUrl`, the app trusts the server's values without a prompt by default. The `trustBootstrapDelivery` key overrides the default, toward prompting or toward trusting, and these steps use it to turn the prompt on.

1. Open the in-app configuration window in Claude Desktop 20.10192.0 or later.
2. Find the **Trust bootstrap-delivered settings** menu, which is how the window shows `trustBootstrapDelivery`. It offers **Not set**, **Trust**, and **Ask each user**.
3. Select **Ask each user**.
4. Export the profile.
5. Deploy the exported profile through device management in place of the old one.

Re-exporting matters for older profiles. Before Claude Desktop 20.10192.0, turning the setting off caused the exported profile to leave the key out, so such a profile carries no instruction to ask anyone.

Two limits apply to the result. First, adding `trustBootstrapDelivery` to your server's JSON accomplishes nothing, because the app accepts the key only from device management or the local configuration file and never from the bootstrap response. Second, the prompt covers only values that a bootstrap response delivers. The same keys, for example `inferenceVertexCredentialsFile`, apply without any dialog when device management delivers them.